An insurance-claims chatbot team is switching its internal tooling, and one administrator wants to cut off a single departing developer's coding assistant quickly. Her idea is to retire the whole area in the Claude Console that the assistant's traffic runs through, then sort out the rest later.

That area is the Claude Code workspace, which Anthropic creates automatically the first time a member of a Claude Platform organization signs in to Claude Code with a Claude Console account. Archiving it affects far more than one person: it disables Claude Code sign-in through Console billing for the whole organization, so every colleague on that billing loses sign-in too.

The narrower action fits her goal. A Claude Code API key stops working when its owner is removed from the workspace or from the organization, so she removes that one member and leaves the workspace unarchived.